Aisha runs engineering at a logistics startup whose main product is a large Phoenix application. A developer has asked to add an Elixir-specific extension to the team's Claude Code setup, and she wants to know what it is supposed to improve before agreeing.

The extension is the Elixir LS plugin, which integrates the ElixirLS language server with Claude Code. Its Claude marketplace listing claims three benefits: more accurate code suggestions, better error detection and a richer understanding of Elixir and Phoenix codebases. The listing attributes these to what the plugin provides when enabled, namely real-time compiler diagnostics, code navigation and language-aware analysis from ElixirLS. For Aisha's application, the supported files are `.ex` source files, `.exs` scripts and `.heex` Phoenix HEEx templates.